# How to unblock an MCP server that Claude Code won't reconnect

You opened `/mcp` in Claude Code, chose **Reconnect** on a server or switched a disabled server back on, and got this refusal:

```text
MCP server <name> is blocked by enterprise managed policy
```

A setting that restricts MCP servers applies to that server, so Claude Code won't connect it. Despite the word "enterprise", the setting may be one of your own. Work through these steps.

1. **Open your own settings first.** Look in `~/.claude/settings.json` and in the project's `.claude/settings.json`. A `deniedMcpServers` entry in either file is enough to trigger the message.
2. **Compare what you find with the four possible causes:**
   - a `deniedMcpServers` entry that matches the server
   - an `allowedMcpServers` list that the server fails to match
   - `strictPluginOnlyCustomization` with `mcp` locked, which blocks servers configured in `~/.claude.json` and `.mcp.json`
   - `disableClaudeAiConnectors`, if the server is a claude.ai connector
3. **Change or remove the setting** if it sits in your user or project file.
4. **Ask your administrator** which managed setting (one your organization deploys) blocks the server if nothing in your files accounts for it.

Version matters if you remember reconnecting successfully in the past. Before v2.1.257, **Reconnect** and re-enable in `/mcp` could connect a server that a policy update had blocked in the middle of a session.